The Sessions page of the Claude Console, at `platform.claude.com/sessions`, is the entry point to the session viewer for Claude Managed Agents (beta). It lists every session in the workspace and gives each one's status, agent, token usage, cost, creator and creation time. Selecting a session opens it in the viewer. Access to the session viewer is limited to Developers and Admins.